While debugging a 3D-printer troubleshooting chat on Claude Fable 5.2, a developer finds two routines that touch old history. One corrects the filament type in a user's earlier message. The other sorts stored content and sometimes drops a piece of Claude's reasoning from the middle of the conversation.

Both routines break the Claude API's prefix check, which runs on each request that sends thinking blocks back to a model with preserved thinking, such as Claude Fable 5.2. The check fails when `system`, `tools`, or an earlier message was changed after Claude produced a thinking block, and that covers the filament correction. It fails as well when a thinking block located between other thinking blocks is omitted or moved, and that covers the sorting routine. The repair is to return assistant turns exactly as the API delivered them and to send the corrected filament type in a new message at the end.